An option can lose a trade study in three ways, and each calls for a different statement in the memo. Breaking a hard requirement calls for the constraint to be identified. Losing under every plausible set of weights calls for that finding to be reported. Winning under certain weightings while losing under the stated one calls for those winning weightings to be pointed out. This three-way treatment of ruled-out options comes from the trade-study-report skill in the Claude for Manufacturing plugin.